**`TOKEN_URL`, `CLIENT_ID`, `JWT_BEARER` and the three timing constants**

`TOKEN_URL`, `CLIENT_ID` and `JWT_BEARER` say where a refresh goes and which app sends it in Anthropic's Python sample for renewing a Linked billing customer's OAuth tokens (Claude Platform OAuth, in beta). `CLIENT_ID` holds an app ID with the `clid_` prefix. Three more constants control timing: refresh when 600 seconds or less remain, wait 10 seconds for an answer and 2 to connect, and send a second request only within 4 seconds. That last value must stay below the 10-second read timeout.

```python
TOKEN_URL = "https://auth.claude.com/v1/oauth/token"
CLIENT_ID = "clid_01ABcDeFgHiJkLmNoPqRsTuV"
JWT_BEARER = "urn:ietf:params:oauth:client-assertion-type:jwt-bearer"
REFRESH_MARGIN_SECONDS = 600
REQUEST_TIMEOUT = httpx2.Timeout(10, connect=2)
SECOND_REQUEST_DEADLINE_SECONDS = 4
```